**Network rules were set, yet Claude answered a message sent from a café**

Amara, a network administrator at an engineering consultancy on the Claude Enterprise plan, configured her Claude organization's IP allowlist and tenant restrictions. Later she saw a colleague mention Claude in Slack from a café laptop and get a reply. She wondered whether the allowlist had failed.

It hadn't. The IP allowlist and tenant restrictions, both available on the Enterprise plan, don't cover the messages people send Claude in Slack through Claude Tag, the product that runs Claude there.

Claude Tag does let an Owner control who can invoke Claude, by role. On Enterprise, **Restrict to roles with Claude Tag access** limits Claude to members whose role grants the **Claude Tag in Slack** capability, in channels and DMs. It sits under **Claude's access**: **Channels** tab, **Slack** row, **Advanced** tab.